On the redirect, `access_denied` means either that the person declined or that they can't approve the request. An app using signing in with Claude (beta) should respond in two ways. First, tell the person that the sign-in didn't complete, using wording that doesn't presume a refusal, for example "Sign-in with Claude didn't complete." Second, present another way to log in.